**What `additionalContext` is for**

`additionalContext` in a Claude Code hook's output is meant for what Claude should know about the current environment or the operation that just ran:

* Environment state: current branch, deployment target, active feature flags
* Conditional project rules: which test command applies to the file just edited, which directories are read-only in this worktree
* External data: open issues assigned to you, recent CI results, content from an internal service

Instructions that never change belong in CLAUDE.md, which loads without running a script and is the standard place for static project conventions.